**`message_count` and `skills_used_count` in `science_metrics`**

`message_count` and `skills_used_count` are fields of the `science_metrics` object in the Claude Enterprise Admin API (Enterprise plans only), returned by:

```
GET /v1/organizations/analytics/users
```

`message_count` is the number of messages sent in Claude Science sessions. `skills_used_count` is the total number of skill invocations in those sessions. They differ in coverage: use of the Claude Science plugin in Claude adds to skill counts, whereas message counts cover only the standalone Claude Science app, which has closed.